**I've got a Stop hook in Claude Code, and I'd love for it to see something about background work and scheduled jobs. Also, can my status line script find out about the current PR?**

Claude Code 2.1.145 (May 19, 2026) covered both requests.

For hooks, the input passed to Stop hooks and to SubagentStop hooks gained two fields, `background_tasks` and `session_crons`. Your hook script can read them from its input along with the existing fields.

For the status line, the JSON input that Claude Code hands to it began including GitHub repository and pull request information. That data is conditional: it's included when Claude Code detects it, so write your script to cope with the information being absent.